`customer-research` and `response-drafting` are two of the five skills in Anthropic's Customer Support plugin. The first, `customer-research`, covers multi-source research methodology, source prioritization and answer synthesis. The second, `response-drafting`, deals with writing to customers and covers communication best practices, tone guidelines and templates for common scenarios.